**Q: Reading traces from my research assistant on the Claude API, I see four searches go out together, and some look like hunches. I never asked for that. Is it normal?**

Yes. Claude's latest models run independent tool calls in parallel, meaning calls where none needs another's result go out at the same time. No special prompt is required. Research is a typical place to see it: the model launches multiple speculative searches at once. The same habit shows up with files, where it reads several at once to build context faster. Your four searches fit that pattern. The behavior is also steerable, so a prompt can push the model toward more parallel calls or toward fewer.